**Decision guide: choosing the scope of a smart report**

A smart report is Claude Enterprise's analysis of how a team uses Claude, available once an Owner or Primary Owner has turned the feature on. Before creating one, settle three questions.

**Whole organization or one team?**
Prefer a functional team, such as sales, finance, marketing, or engineering. Claude groups the sampled sessions into clusters of similar work, and a team-level report produces clusters specific enough to act on. It also keeps the analysis on spend and adoption: what kinds of tasks people bring, which surfaces and connectors they use, and what it costs.

**Which filter defines the team?**

- *Your groups already match your teams.* Filter by group. Reports can be filtered by groups that use role-based permissions.
- *You need groups and want to build them by hand.* Create them manually in **Organization settings > Groups**.
- *You use SCIM directory sync.* You can sync groups from your identity provider (IdP) and filter on those.
- *Your IdP groups don't map cleanly to functional teams.* Pass department and cost center from the IdP via SCIM, and filter on department or cost center instead.

**Who runs the report?**
If the person who needs it is a team lead or department head, there is no need to make them an admin. Access to smart reports can be delegated to them, and a delegate creates and views reports limited to the groups, departments, or cost centers assigned to them. The delegation itself must be done by a Primary Owner, an Owner, or a custom role that holds both Analytics and Identity & Access permissions. A custom role with only one of those two permissions doesn't meet the requirement.